**Local changes versus the claude.ai account in Claude Code**

Changing a file in Claude Code's synced account-skills folder does not save that change to the claude.ai account. Starting with version 2.1.275, dated September 17, 2026, the results of the Write and Edit tools said so and told how to save the change. A related split between local and account state concerns plugins. Those installed locally through `/plugin` are one set, and those enabled on claude.ai are another. The tool that reports the claude.ai set only is `ListPlugins`, whose description was clarified for Claude in that release.